**Why renaming a lead agent doesn't move its helpers forward**

Changing only the name or system prompt of an agent that delegates work leaves the versions of its helper agents untouched. With the Claude Managed Agents beta, a helper's version is fixed at the delegating agent's creation and is set again only by a later update to the delegating agent that carries the list of helpers. That list is `predefined_agents` (Java, PHP: `predefinedAgents`; C#, Go: `PredefinedAgents`), which appears under both `subagents` and `workflows` in the `multiagent` configuration, and every entry in it stands for one version.